**Q: New to tool use here. What does a custom tool definition for Claude actually look like?**

On the Claude API, a custom tool is a dict with three keys: `name`, `description` and `input_schema`. The `input_schema` describes the arguments as an object schema, with `properties` for each parameter and a `required` list of parameter names. Here is a one-parameter tool in Python:

```python
get_policy = {
    "name": "get_policy",
    "description": "Retrieve the policy bound to a claim.",
    "input_schema": {
        "type": "object",
        "properties": {
            "claim_id": {"type": "string", "description": "Claim ID"}
        },
        "required": ["claim_id"],
    },
}

TOOLS = [get_policy]
```

Collect one such dict per tool in a list and pass that list in the `tools` parameter, as in `tools=TOOLS`. The claims agent in the Claude Cookbook's Cost Optimization guide defines all 12 of its tools in this shape.